After years of web work, Ingrid took a contract on an embedded control panel written in Slint. In her first week she hit syntax she didn't know, elements that landed in the wrong place, and errors during compilation. She wanted to see which of these problems a Claude plugin claimed to address.

She found Slint AI Plugins in the Claude marketplace and read the description of its `slint` component. The listing names the topics that it covers: the Slint language, layout, compile-time gotchas, interop, and the MCP server. Her unfamiliar syntax falls under the language, her misplaced elements under layout, and her build errors under compile-time gotchas. Interop refers to working across languages, and the same description mentions wiring `.slint` UI code to Rust, C++, JS or Python.

All three of Ingrid's first-week problems matched a topic on that list.